Kofi's ported compression library now behaves like the original, but the code is dotted with notes about bugs, unfinished bits and slow spots that were put off during translation. He is tempted to clear them all in one large commit.

The Claude Code Migration Kit handles these notes after the Step 6 done-gate, the point at which behavior matching is declared complete. `prompts/06-post-parity.md` burns down the deferred markers, which come in three kinds: `BUG(port)`, `TODO(port)` and `PERF(port)`.

A single commit is not how the prompt works. Each fix is made as its own flagged change, and each one is proved by a parity re-run, meaning the comparison of the new code's behavior with the old code's is run again.